A group finance director oversees two subsidiaries, one on Xero and one on NetSuite, both linked to the same crypto ledger. He asks which set of bills a payment will be compared against.

The `tres-invoice-bill-matching` skill in the TRES Finance plugin for Claude Code decides by counting connected ERPs (accounting systems). With several, as in his case, it tells Claude to ask which one to use, because different ERPs have separate invoice and bill stores. With exactly one, Claude uses it implicitly and mentions "Matching against {companyName} ({integratedApp}).", naming the company and the app. With none, Claude tells the user that an ERP must be connected before matching can happen, points to `https://app.tres.finance/settings/integrations`, and stops.